**Q: My Go MCP server runs over STDIO. I added a couple of `fmt.Printf` calls for debugging and now it's broken. Surely a print statement is harmless?**

A: It isn't harmless in this setup. `fmt.Println()` and `fmt.Printf()` both write to standard output (stdout), and anything extra written to stdout corrupts the JSON-RPC messages of a STDIO-based Model Context Protocol (MCP) server and breaks it. The rule for Go servers on STDIO is to never call either function. Remove those calls and send your debug output to stderr:

```go
// Bad (STDIO): writes to stdout
fmt.Println("Processing request")

// Good (STDIO): defaults to stderr
log.Println("Processing request")
```

The restriction belongs to STDIO-based servers. An HTTP-based MCP server can log to stdout without trouble.